`voice:pushToTalk` is a Claude Code keybinding that controls the voice activation key. Added in version 2.1.71 on March 7, 2026, it made that key rebindable in `keybindings.json`. The default key is space. Combinations of a modifier and a letter, such as `meta+k`, cause no interference with typing.